`validate_notebook.py` performs the automated checks in the cookbook-audit skill of the anthropics/claude-cookbooks repository. It takes the notebook's path as its argument:

```
python3 validate_notebook.py <path>
```

The script catches technical issues and automatically runs detect-secrets, which scans for hardcoded API keys and credentials. That scan applies custom patterns defined in `scripts/detect-secrets/plugins.py` and checks its findings against the baseline stored at `scripts/detect-secrets/.secrets.baseline`.